**Running self-hosted Managed Agents without a Claude API key**

You don't have to supply a Claude API key when a self-hosted Claude Managed Agents server sends model calls to Amazon Bedrock, Google Cloud or Microsoft Foundry, or uses the `gateway` provider. Only the `anthropic` value of `inference.provider` needs one. Every other value makes the server disregard `ANTHROPIC_API_KEY`, `ANTHROPIC_AUTH_TOKEN` and `ANTHROPIC_BASE_URL`, unless you run a model gateway and direct the server to take that gateway's key from one of them.